# Code review: environment for a Claude Code CI job on Linux

The job passes its prompt as text. It is meant to cap command memory at about 4 GB and allow longer background builds.

```bash
export CLAUDE_CODE_TOOL_MEMORY_LIMIT=4e9
export BASH_DEFAULT_BACKGROUND_TIMEOUT_MS=3600000
claude -p "Build the project and fix any errors"
```

**Line 1.** Claude Code can't read `4e9` as a size and ignores it. Write plain bytes or use a `K`, `M`, `G`, or `T` suffix. Note that `0`, `off`, `false`, `no`, and `none` disable the cap. The variable works on Linux and WSL from v2.1.233.

**Line 2.** This variable (v2.1.336 or later, in milliseconds) raises the 30-minute background default when set above `1800000`, without touching foreground timeouts. A `-p` run with a text prompt has a 10-minute default, which you raise by setting `BASH_DEFAULT_TIMEOUT_MS` above `600000`. Anything past 2 hours needs `BASH_MAX_TIMEOUT_MS` above `7200000`. Both of those also change foreground timeouts.

**Missing line.** With `CLAUDE_CODE_TOOL_MEMORY_CGROUP_EXCLUDE` unset, the other process kinds under the cap come from configuration Anthropic delivers from the server, and that can change over time. Set the variable (v2.1.246 or later) for a stable set. `all-new` caps only Bash, PowerShell, and Monitor commands.

**Verification.** The cap relies on a memory cgroup. If Claude Code can't create it, commands run with no cap, and the debug log from `claude --debug` explains why. The on or off result from the first process Claude Code starts holds until relaunch, so a changed value, a removed value, or a repaired setup requires a fresh `claude` launch.

```bash
export CLAUDE_CODE_TOOL_MEMORY_LIMIT=4G
export CLAUDE_CODE_TOOL_MEMORY_CGROUP_EXCLUDE=all-new
export BASH_DEFAULT_TIMEOUT_MS=3600000
claude -p "Build the project and fix any errors"
```